# Evidence over narration: checks in the Claude Code Migration Kit's gap inventory prompt

The gap inventory prompt in Anthropic's Claude Code Migration Kit (`prompts/02-gap-inventory.md`) builds a table of code sites needing explicit translation decisions. Several of its rules rely on counts and cited lines instead of an agent's own account, and two of them point to earlier runs.

Run 1 supports independent review. Two skeptic reviewers attack each batch of entries, which doubles the spend, as the prompt itself says. According to the prompt, citing RUN-NOTES, that round in Run 1 turned up seven evidence defects among twenty rows that had otherwise been confirmed.

Run 2 supports mechanical totals. The prompt reports that a narrated total in that run didn't reconcile. The orchestrator, the agent that merges the workers' output files, is therefore required to report a receipt: what `wc -l` prints for the merged inventory file.

The same preference shapes the start of the step. Sites where the gap appears are enumerated by grep and script, not judgment, and the list is saved to a file with a count. Completion is then a check against that list, since the inventory is done only once every listed site has its row.

Counts also monitor work in progress. Each parallel worker writes to its own shard file, and the prompt's progress invariant says shard row counts must grow from one poll to the next. Three minutes without growth marks the worker as failed. Claude is then to recover that worker's rows from the journal or disk and report the stall.